**`browser_toolset_20260801`: five additions to screenshot control**

`browser_toolset_20260801`, the browser use tool for driving a browser that an application hosts, built on screenshot-and-click control when it launched on the Claude API on August 19, 2026. It added five capabilities:

- element references
- form input
- tab management
- download reporting
- file upload

File upload differed from the rest of the list in being described as opt-in, so a developer had to choose to enable it.